**Q: Everyone here calls our mail box by its short alias, `mailhub`, so I used that for `mail.host` in self-hosted Claude Managed Agents. Now I get a certificate complaint. Why?**

The alias probably isn't on the certificate. `mail.host` has to be a name that the mail server's certificate lists. If it isn't, the server log and the `check-mail` command show `the certificate is not valid for the configured host`.

Look at the names on the certificate and use one of them. For example, if it lists `mailhub.example.com`, set `mail.host` to `mailhub.example.com`, and then restart the Managed Agents server.

Check the wording of your error first, though. A message containing `the certificate is signed by an authority this host does not trust` concerns who issued the certificate and has a separate fix.